# Memo: rolling Claude Tag out to more Slack channels

**To:** the engineer taking over channel onboarding
**About:** the Claude Tag API, which is in beta and open to Claude Enterprise organizations only

Start by seeing which channels the API lists for the workspace. With the Anthropic Python SDK, pass Slack's own workspace ID and iterate, and more pages load as needed:

```python
client = anthropic.Anthropic()

channels = client.beta.organization.claude_tag.slack_channels.list(
    slack_workspace_id="T01ABCD2EFG"
)

for channel in channels:
    print(f"{channel.id}: {channel.slack.channel_id}")
```

To check a single channel, add `slack_channel_id` to the same call. It then looks up that one channel, disregards the cursor and any valid limit, and returns no cursor.

Pace the writes. Every `POST` and `DELETE` counts as a change, and the organization's change budget permits a burst of 60 before settling to 1 per second. Past that, the answer is `429 Too Many Requests`.

Channel setup has a second source of throttling: Slack's own rate limits can also cause a `429` on a request to set up a channel. The response to either kind is identical. Read `retry-after`, wait that many seconds, and resend.

Log three headers from each response: `anthropic-ratelimit-requests-limit`, `anthropic-ratelimit-requests-remaining` and `anthropic-ratelimit-requests-reset`. They describe whichever budget, reads or changes, the request was checked against, and they appear whatever the status. Make the logger tolerate their absence, because requests turned away before that check have none. That covers a wrong key, scope or headers, the blanket `404` for an organization without the API, and the access error for one that isn't enabled for changes or has a restricted compliance configuration.